Late in a project, a biostatistician traces an odd result back to one number that was mistyped when an outside study's report was copied into the company's records. Several later analyses had already used it. She wonders how common such slips are and what could stop them at the start.

Ashu Singhal, co-founder of the biotech R&D platform Benchling, considers them routine. "Almost always in these external study data transcription processes there's some data error that happens," he said in Anthropic's case study on Benchling. The company's answer is Data Entry Assistant, a Claude-powered tool that converts study reports and instrument files into structured, searchable records. According to the case study, automating the transcription with Claude significantly reduces these errors and helps prevent mistakes that would otherwise cascade through the research process.